The Claude Code Security Reviewer documentation gives two best practices about the content of custom false positive filtering instructions. "Be specific" means including details about the security architecture, and its example is "We use AWS Cognito for all authentication". "Document assumptions" means explaining why certain patterns are excluded, illustrated by "k8s resource limits prevent DOS". Both apply to the text file supplied to the GitHub Action in anthropics/claude-code-security-review.